**`deniedMcpServers` and ports**

`deniedMcpServers`, Claude Code's MCP denylist, matches ports in `serverUrl` entries exactly as the `allowedMcpServers` allowlist does. The entry `https://staging.example.com/*` blocks `https` servers on that host on port 443 only, so a server at `https://staging.example.com:8443/api` isn't blocked by it. Writing `https://staging.example.com:*/*` blocks `https` servers on every port of that host. The broadest form blocks the host over any scheme and on any port:

```json
{
  "deniedMcpServers": [
    { "serverUrl": "*://staging.example.com:*/*" }
  ]
}
```